Halfway through a bootcamp capstone, Marisol notices that her repository spells things five different ways: some variables use underscores, some use capitals, and file names follow no pattern. She wants one scheme covering both her JavaScript front end and her Python back end.

The sample `code-standards` skill offers such a scheme. It belongs to `code-quality`, a made-up Claude Code plugin used as the standard example in the plugin-structure skill of plugin-dev (anthropics/claude-plugins-official). Variables use camelCase in JavaScript and snake_case in Python. Functions use camelCase and are named as descriptive verb-noun pairs. Classes use PascalCase, constants use UPPER_SNAKE_CASE, and module files use kebab-case.

The skill's own samples fit these rules: `calculateTotal` is a verb-noun function name, `MAX_RETRIES` is a constant, and `DataProcessingError` is in PascalCase. Only the variable rule is split by language in the list.